# How to recover when a spend limit change fails in Claude Code

You changed a spend limit and Claude Code reported a failure. Work through these steps.

1. **Look for a reason after the colon.**

   ```text
   Could not update your spend limit: <reason from the server>
   ```

   A reason means the server rejected your change. Choose a limit that satisfies it, for example a lower amount, and submit again.

2. **Retry if no reason appears.** Some failures, such as a dropped connection, arrive without an explanation from the server. Claude Code then shows only the generic `Could not update your spend limit`, and the failure may be transient.

3. **Take your version into account.** Before v2.1.216, every failure produced the generic form, so on those versions a bare message says nothing about whether the server gave a reason. On v2.1.327 or later, an attempt to remove the limit produces a generic form beginning `Could not remove your spend limit`.

4. **Switch to the browser if it keeps failing.** Make the change from your claude.ai billing settings.

## If the problem is a Console balance

A Console organization that has run out of prepaid credits sees a different error, `Credit balance is too low`, and fixes it in a different place. Add credits at platform.claude.com/settings/billing, and consider turning on auto-reload there so that the balance is refilled before it falls to zero. To stop a single project from spending the organization's whole balance, set per-workspace spend caps in the Console.